A help desk ticket at a university quotes an ID beginning with `slir_` and asks whether the researcher's plea for more Claude spending was ever answered. The technician would rather not scroll through the whole queue to find it.

One lookup answers the ticket. The Claude Enterprise Admin API, in public beta for Enterprise organizations with usage credits enabled, offers `GET /v1/organizations/spend_limit_increase_requests/{spend_limit_increase_request_id}`. It returns a single SpendLimitIncreaseRequest, the record of a member's ask for a higher limit, whose `status` is `pending`, `approved` or `denied`. The key needs the `read:spend_limits` scope.

```bash
curl "https://api.anthropic.com/v1/organizations/spend_limit_increase_requests/slir_01AbCdEfGhIjKlMnOpQrSt" \
  -H "x-api-key: $ANTHROPIC_ADMIN_KEY"
```

A 404 has two possible causes: the request isn't found in this organization, or the requester is no longer a member. A correct ID therefore still returns 404 if the researcher has left.